**We've made a service account in our Claude API organization. How do I attach a workspace to it, see which ones it has, and detach one later?**

Three of the beta Organization endpoints do this, all under the service account's `workspaces` path:

```
POST   /v1/organizations/service_accounts/{service_account_id}/workspaces
GET    /v1/organizations/service_accounts/{service_account_id}/workspaces
DELETE /v1/organizations/service_accounts/{service_account_id}/workspaces/{workspace_id}
```

The `POST` adds a workspace to the service account, and the `GET` on the same path lists its workspaces. To remove one, send the `DELETE`, which puts the workspace's ID at the end of the path. Each of the three calls requires an OAuth access token with the `org:admin` scope, from `ant auth login --scope org:admin` or a workload identity federation rule. An Admin API key is not accepted for any of them.